**Zoom's Mail Write Scopes: `mail:write` and `mail:write:admin`**

An OAuth scope is a named permission that a Zoom app holds, and each scope is tied to a list of associated APIs. The partner-built Zoom plugin in the GitHub repository anthropics/knowledge-work-plugins includes a reference of Zoom's classic OAuth scopes, `classic-scopes.md`, drawn from Zoom's developer documentation. Its Mail category contains two write scopes.

These two scopes differ in reach. `mail:write` lets an app read and write the content of the user's own mailbox. `mail:write:admin` lets an app read and write the content of all mailboxes under the account, along with account-level settings.

Their API lists hold the same entries, so choosing between them settles whose mail the app can act on and leaves the set of operations unchanged. For emails, both scopes cover creating, sending, updating and deleting. Drafts can be created, updated, sent and deleted, and threads can be updated and deleted. Two batch operations are included, one that modifies specified emails and one that deletes them. Individual emails and whole threads can be moved to the TRASH folder and moved out of it again.

A second group of APIs concerns how the mailbox is organized and shared. Both scopes allow an app to create, update, patch and delete labels. Email filters can be created and deleted. Delegate access on the mailbox can be granted and revoked, and the mailbox vacation response setting can be updated.

An app that sends email from the user's own mailbox and files it under a new label therefore fits `mail:write`. The same app working across every mailbox in the account calls for `mail:write:admin`.